**`inference_geo` in `CLAUDE_CODE_EXTRA_BODY`**

An `inference_geo` value set in the `CLAUDE_CODE_EXTRA_BODY` environment variable began reaching two more kinds of request in Claude Code 2.1.354 (December 21, 2026): status summaries and `--bg` names were changed to send it. The same change included a model rule. If the small model, the one set by `ANTHROPIC_DEFAULT_HAIKU_MODEL`, was Haiku 4.5, those requests used the session's model.